**I already set up a handful of MCP servers in Claude Desktop, and I'd rather not enter them all again for Claude Code. Was an import ever added?**

It was. Claude Code 0.2.36, dated April 2, 2025, added a command that imported MCP (Model Context Protocol) servers from Claude Desktop:

```
claude mcp add-from-claude-desktop
```

The direction is in the name: the servers come from Claude Desktop and are added to Claude Code. It suits your case, where the servers already exist in the desktop app. For a server that you have as a JSON definition instead, the same 0.2.36 release added a separate command, `claude mcp add-json <n> <json>`, which added MCP servers as JSON strings.